Firmware engineers at an e-bike maker switch branches while chatting with a test assistant on Claude Fable 5.1. The app kept the branch name and today's date in the opening message and overwrote them as they changed, which started producing 400 errors.

Claude Fable 5.1 has preserved thinking, so editing the system prompt or an earlier message can invalidate the thinking that followed. On the Claude API, `system` and the first message are built once and sent unchanged. An updated date, file or other value goes in its own text block of the user message about to be sent, after any tool results:

```json
{
  "role": "user",
  "content": [
    { "type": "text", "text": "Environment update: the current branch is now release-2." },
    { "type": "text", "text": "Run the tests again." }
  ]
}
```

The app states the value only when it changes and leaves the block there on later requests.